**Two Dates That Get Confused: The ID Suffix and the Retirement Date**

Many full Claude model IDs end in eight digits that read like a date. Those digits are part of the name and do not say when the model stopped being available. Placing each ID beside its retirement date makes the gap visible.

| Model | Full ID | Retired |
|---|---|---|
| Claude 2.0 | `claude-2.0` | Jul 21, 2025 |
| Claude 2.1 | `claude-2.1` | Jul 21, 2025 |
| Claude Sonnet 3 | `claude-3-sonnet-20240229` | Jul 21, 2025 |
| Claude Sonnet 3.5 | `claude-3-5-sonnet-20240620` | Oct 28, 2025 |
| Claude Sonnet 3.5 | `claude-3-5-sonnet-20241022` | Oct 28, 2025 |
| Claude Opus 3 | `claude-3-opus-20240229` | Jan 5, 2026 |
| Claude Haiku 3.5 | `claude-3-5-haiku-20241022` | Feb 19, 2026 |
| Claude Sonnet 3.7 | `claude-3-7-sonnet-20250219` | Feb 19, 2026 |
| Claude Haiku 3 | `claude-3-haiku-20240307` | Apr 20, 2026 |
| Claude Opus 4 | `claude-opus-4-20250514` | Jun 15, 2026 |
| Claude Sonnet 4 | `claude-sonnet-4-20250514` | Jun 15, 2026 |
| Claude Opus 4.1 | `claude-opus-4-1-20250805` | Aug 5, 2026 |

The suffix cannot predict the order. Claude Sonnet 3 and Claude Opus 3 share `20240229`, yet they were retired more than five months apart. The two Claude Sonnet 3.5 IDs have different suffixes and left on the same day. Claude Haiku 3 outlasted Claude Haiku 3.5 by two months.

These retirement dates hold for four platforms: the Claude API, Claude Platform on AWS, Claude Models on Google Cloud (Anthropic managed) and Microsoft Foundry. Amazon Bedrock and Claude Models on Google Cloud (Google managed) decide their own schedules, so the table does not describe them.